At a game studio that uses Claude through Google Cloud (Anthropic managed), a build engineer called Sven wants to send design documents from a script. He is unsure where the project and workspace go, and which credential to present.

For the beta Upload File method on Google Cloud (Anthropic managed), both identifiers sit in the URL itself, on the host `claude.googleapis.com`. The bearer token is an access token printed by the gcloud command line tool.

```bash
curl https://claude.googleapis.com/v1/projects/$ANTHROPIC_GOOGLE_CLOUD_PROJECT/locations/global/workspaces/$ANTHROPIC_GOOGLE_CLOUD_WORKSPACE_ID/invoke/v1/files \
    -H 'Content-Type: multipart/form-data' \
    -H 'anthropic-version: 2026-10-21' \
    -H "Authorization: Bearer $(gcloud auth application-default print-access-token)" \
    -F 'file=@/path/to/file'
```

The path runs through `projects`, `locations/global` and `workspaces` before ending in `invoke/v1/files`. Sven exports `ANTHROPIC_GOOGLE_CLOUD_PROJECT` and `ANTHROPIC_GOOGLE_CLOUD_WORKSPACE_ID`, and the shell fills in the token by running `gcloud auth application-default print-access-token` when the command executes.